`mcp__` entries in a Claude Code subagent's `tools` and `disallowedTools` fields address a whole MCP server at once. In `tools`, `mcp__github__*` gives the subagent every tool from the `github` server. In `disallowedTools`, either `mcp__github` or `mcp__github__*` withholds that server's tools, and `mcp__*` withholds every MCP tool from any server. This definition removes the `github` server's tools and keeps the others:

```yaml
---
name: local-only
description: Inherits every tool except those from the github MCP server
disallowedTools: mcp__github
---
```